`client.Organization.Plugins.Versions.Download` fetches the content of an organization plugin's version in the Anthropic Go SDK by calling GET /v1/organizations/plugins/{plugin_id}/versions/{version}/content. Its return value is a raw `*http.Response` instead of a typed SDK struct such as `*anthropic.PluginVersion`. The positional string argument is the version, and it is followed by an `anthropic.OrganizationPluginVersionDownloadParams` struct.

```go
client.Organization.Plugins.Versions.Download(ctx context.Context, version string, params anthropic.OrganizationPluginVersionDownloadParams) (*http.Response, error)
```